**Written rubrics and live observation: two views of one Agent Skill**

Developers learn how an Agent Skill (a `SKILL.md` of instructions for Claude) performs in two ways, and each suits a different question.

The first is a structured evaluation. Anthropic's example is a JSON object with four fields, here filled in for a PDF task:

```json
{
  "skills": ["pdf-processing"],
  "query": "Extract all text from this PDF file and save it to output.txt",
  "files": ["test-files/document.pdf"],
  "expected_behavior": [
    "Saves the extracted text to a file named output.txt in a clear, readable format"
  ]
}
```

The task goes in `query`, its inputs in `files`, the Skill under test in `skills`, and the success criteria in the `expected_behavior` array. Nothing built in currently runs such an object, so the developer supplies the system that does.

The second is watching Claude B, a fresh instance with the Skill loaded. For a newly created Skill, Claude B gets related use cases, and the developer checks whether it locates the right information, applies rules correctly and completes the job. Any miss goes back, described specifically, to Claude A, the instance that helped write the Skill.

Once a Skill is established, the tasks change: Claude B receives real work instead of test scenarios. The developer records struggles, successes and surprising choices, shows Claude A the present `SKILL.md` along with those observations, applies the refinements and retests on similar requests, cycling again as new situations appear.